When a developer needs the exact path name of a Zoom Commerce API endpoint, the `../examples/` folder is not the canonical place to get it, because that folder is meant for orchestration patterns. Discovering endpoints and taking inventory of them is the job of the Commerce reference file, `commerce.md`. This division is stated in the rest-api skill of the Zoom plugin in the anthropics/knowledge-work-plugins repository.